"Send us the identifier we should trust," a printing vendor writes to a book publisher whose proof-tracking agent will call the vendor's MCP server. The publisher's developer isn't sure which value is meant.

It is the issuer URL. The agent uses workload authorization grants in Claude Managed Agents, a request-only beta on the Claude API for calling an MCP server under the agent's own identity. Creating the `wag` credential returns an `auth` object:

```json
{
  "type": "wag",
  "mcp_server_url": "https://mcp.example.com/mcp",
  "aud_tenant": null,
  "scope": "tickets:read",
  "issuer": "https://identity.anthropic.com/issuers/iss_abcdefghijklmnopqrstuv"
}
```

The submitted fields are echoed, with `aud_tenant` as `null` when unset. `issuer` identifies the publisher's organization in every grant, the signed token that Anthropic exchanges for access. All of the organization's `wag` credentials have the same one, and it doesn't open in a browser. The full URL gets registered with the MCP server's authorization server, which is also where the agents are given access.